An on-call engineer at a game studio noticed that Tuesday's Claude spend jumped. The daily total doesn't reveal when it happened, and an earlier pull for the whole month showed only a week of rows.

Two parameters of the Claude API's legacy `GET /v1/organizations/analytics/cost_report` endpoint (Claude Enterprise plan, API key with the `read:analytics` scope) explain both. `bucket_width` sets the size of each time bucket, and `limit` (minimum 1) caps the buckets per page:

- `1d`, the default: 7 buckets by default, 31 at most
- `1h`: 24 by default, 168 at most
- `1m`: 60 by default, 256 at most

```
GET /v1/organizations/analytics/cost_report?starting_at=2026-03-10T00:00:00Z&ending_at=2026-03-11T00:00:00Z&bucket_width=1h
```

For the month, `limit=31` with daily buckets fits one page. New integrations use `GET /v1/organizations/analytics/cost`.